# How the Model Context Protocol Judges Change

The Model Context Protocol (MCP) has a written set of design principles for deciding how it should develop. They guide three activities: evaluating protocol proposals, weighing tradeoffs, and evolving MCP over time. Their scope covers Specification Enhancement Proposals (SEPs), the proposals that MCP's Core Maintainers accept or reject, and it also covers MCP extensions.

A second body of guidance has a similar name and a different job. The specification's architectural design principles describe how MCP servers and clients are built. The design principles described here concern the development of the protocol itself, and the two sets are distinct.

There are eight principles, each phrased as one value preferred over another:

1. Convergence over choice
2. Composability over specificity
3. Interoperability over optimization
4. Stability over velocity
5. Capability over compensation
6. Demonstration over deliberation
7. Pragmatism over purity
8. Standardization over innovation

The numbers in this list carry no priority. If two principles pull in opposite directions on a proposal, MCP weighs one against the other instead of consulting a ranking. An author therefore cannot settle a dispute by pointing out that one principle appears earlier than another.

Core Maintainers cite these principles when they accept a SEP and when they reject one. A proposal is not expected to stay silent when it departs from a principle. When it cuts against one of the eight, it should state that openly and argue why.